Supplying a schema to Claude through structured outputs or strict tool use does not rule out every mismatch, because in rare cases the response departs from that schema. Such a response should be thrown away, and any tool calls inside it should be left unexecuted. On models later than Claude 5.5, the Claude Messages API can flag the situation by setting `stop_reason`, the field that explains why generation ended, to `schema_enforcement_failed`.